**An explicit cache breakpoint that advances with each turn (Claude Messages API, Python SDK)**

An explicit cache breakpoint is a `cache_control` field set on one content block. In a multi-turn chat, it goes on the final block of the final message, and each turn marks the new final block. Claude's prompt caching then finds the longest sequence of blocks already cached and uses it, so earlier context isn't processed again.

```python
client = anthropic.Anthropic()

response = client.messages.create(
    model="claude-opus-5-6",
    max_tokens=1024,
    messages=[
        # ...earlier turns
        {
            "role": "user",
            "content": [
                {
                    "type": "text",
                    "text": "Now plan day three of the trip.",
                    "cache_control": {"type": "ephemeral"},
                }
            ],
        },
    ],
)
```